**Spotting a Claude Code machine that ignores the managed retention period**

After an administrator sets `cleanupPeriodDays` in Claude Code managed settings, some machine may still fail to apply it. Two signs in the `retention_sweep` OpenTelemetry event reveal this, and either one is enough: the reported period doesn't match the managed number, or the default flag reads `"true"`. The period is in `period_days` and the flag is `used_default`. A query has to convert the period and any counter from string to number first, since the event carries them as strings.